Get Compliance Settings is an endpoint of the Claude API, called as `GET /v1/organizations/compliance_settings`. It retrieves the Compliance Settings of your organization. The Claude API reference lists it among the beta organization endpoints. Its response includes a `state` field that reflects whether the Compliance API is enabled for the organization, and the path takes no identifier because each organization has exactly one Compliance Settings resource.

```
GET /v1/organizations/compliance_settings
```